Per-agent permissions at an MCP gateway depend on the gateway knowing which agent is calling. A self-hosted Claude Managed Agents server can supply that proof: the agent's MCP calls carry a short-lived JSON Web Token (JWT), signed by the server, that names the agent. The gateway or MCP server validates it using your published public keys. Order matters, since calls can fail when tokens arrive at a receiver not yet configured to accept them. This feature is agent identity.